**Q: I've got the meeting number, password and OBF token. In C++ on Linux, which Zoom Meeting SDK fields take them?**

The example in the partner-built Zoom plugin's Linux Meeting SDK bot guide (`anthropics/knowledge-work-plugins`) builds a `JoinParam` with `userType` set to `SDK_UT_WITHOUT_LOGIN`. It then fills the `JoinParam4WithoutLogin` struct reached through `joinParam.param.withoutloginuserJoin`. The number goes in `meetingNumber`, the display name in `userName` and the password in `psw`. The OBF ("on behalf of") token goes in `app_privilege_token`. Finally, `Join` is called on `meetingService`, an `IMeetingService*`.

```cpp
JoinParam joinParam;
joinParam.userType = SDK_UT_WITHOUT_LOGIN;

JoinParam4WithoutLogin& param = joinParam.param.withoutloginuserJoin;
param.meetingNumber = meetingNumber;
param.userName = botDisplayName.c_str();
param.psw = password.c_str();
param.app_privilege_token = obfToken.c_str();  // OBF token

SDKError err = meetingService->Join(joinParam);
```